Patients of a veterinary clinic get booked through a chat window, and its developer already has a Java class, `FindOpenSlot`, that searches the calendar. What's missing is a way to offer that class to Claude in a request. In the Anthropic Java SDK, `MessageCreateParams.Builder.addTool(Class<T>)` does this: it turns the class into a tool, a function Claude may ask to call. The method sits on the builder of the beta `MessageCreateParams`, so the import comes from `com.anthropic.models.beta.messages`, the call goes through `client.beta().messages().create(...)`, and the reply is a `BetaMessage`.

```java
import com.anthropic.client.AnthropicClient;
import com.anthropic.client.okhttp.AnthropicOkHttpClient;
import com.anthropic.models.beta.messages.*;
import com.anthropic.models.messages.Model;

AnthropicClient client = AnthropicOkHttpClient.fromEnv();

MessageCreateParams.Builder createParamsBuilder = MessageCreateParams.builder()
    .model(Model.CLAUDE_OPUS_5_6)
    .maxTokens(2048)
    .addTool(FindOpenSlot.class)
    .addUserMessage("Is there a checkup free on Friday?");

BetaMessage response = client.beta().messages().create(createParamsBuilder.build());
```

`FindOpenSlot` has to be a top-level or `static` nested class.